**If the recommended responses for Claude's memory tool are only suggestions, can I reword them and also drop the commands I don't care about?**

Rewording is fine, but dropping commands is not. Anthropic's specifications for the memory tool (`memory_20250818`) describe recommended behaviors and return strings. Claude reads whatever text your `tool_result` block contains, so your handler can send different strings when the application needs them. The suggested opening for a file view, for instance, is "Here's the content of {path} with line numbers:", and you may phrase it another way.

The command set is a different matter. Your client-side implementation must handle each memory command, including `view`, `create`, `str_replace` and `insert`. Rejecting paths outside `/memories` is also a requirement, whichever wording you choose for the responses.